Ask Claude in the Claude for Government admin portal sends each question to a model endpoint inside the Claude for Government FedRAMP High boundary. The conversation so far and whatever Claude reads for the question go along with it. Anthropic chooses the model, and the models that the agency's seat tiers allow don't limit that choice.